The contract-review gotchas file in Anthropic's Small Business plugin describes Net-30 as the standard payment term and Net-60 as longer than typical but common in large enterprise procurement templates. For Net-60 in a Fortune 500 vendor agreement, the skill is to use a yellow label rather than a red one and to suggest asking for Net-45 as a compromise, which may be accepted especially for recurring work. It should also note that payment terms in a Fortune 500 template are often non-negotiable in the first engagement.